A bioinformatician and her co-author are stuck on a manuscript. The analysis is sound, yet the introduction promises something the results never deliver.

For such a mismatch, the Problem Inversion Strategies reference in the scientific-problem-selection skill of Anthropic's Bio-Research plugin gives a seven-step framework. It belongs to Answer Seeking Question, the strategy of finding the question that existing data answers. The authors write down, in order:

1. The original question they asked.
2. The data obtained, meaning what they actually found.
3. Why the data doesn't answer the question.
4. What the data does show clearly.
5. Which questions those findings could answer, with three options.
6. Which of them is most interesting.
7. How to reframe the paper or project.

The last step gives them the new framing for the manuscript.